**Q: I put our plugin under `enabledPlugins` in Claude Code managed settings, but a user's Claude Desktop Code session still says `Path is outside the workspace folders allowed by your administrator`. Did I miss a step? Do I need `allowManagedHooksOnly` too?**

You don't need `allowManagedHooksOnly`. That key stops users' own hooks and isn't part of this fix. Check two other things.

First, the managed settings must register the plugin's marketplace. If they don't yet, add it under `extraKnownMarketplaces`.

Second, the user has to pick up the change. After the settings reach the device, ask the user to restart Claude Desktop and start a new local session. The first session can still show the message, and in that case the user should start another one.